A new registration for a Zoom webinar can reach your endpoint as a webhook notification through the `webinar.registration_created` event. Three more events cover the webinar itself: scheduling triggers `webinar.created`, the beginning triggers `webinar.started`, and the end triggers `webinar.ended`. These four are the webinar events listed by the Zoom plugin's webhook subscriptions reference in Anthropic's knowledge-work-plugins GitHub repository.